**True or false: code execution alongside Claude's web search and web fetch tools**

Five statements follow about how the Claude API's code execution tool, a sandbox where Claude runs Bash commands and edits files, relates to the web tools.

**1. "Dynamic filtering only works once the code execution tool is added to `tools`."** False. Dynamic filtering means that Claude filters search or fetch results in the code execution environment before they reach the context window. When it runs, the API automatically provisions the code execution that the request needs.

**2. "With `web_fetch_20260209` in the request, code execution adds no charge."** True. When a request includes `web_search_20260209`, `web_fetch_20260209` or a later version of either, code execution in that request costs nothing beyond standard token costs.

**3. "The free treatment covers filtering, but code that Claude writes for analysis is billed."** False. It applies both to the code behind dynamic filtering and to any code Claude runs directly in the same request. Standard code execution pricing applies to requests that contain neither web tool.

**4. "Any current code execution version pairs with the current web tools."** False. The web search and web fetch versions from `web_search_20260209` and `web_fetch_20260209` onward require `code_execution_20260120` or later as their code execution version. Of the three current versions, that leaves `code_execution_20260120` and `code_execution_20260521`, and it excludes `code_execution_20250825`.

**5. "The code execution tool is eligible for zero data retention."** False. The tool is not eligible for zero data retention (ZDR), and data in its container is retained for up to 30 days.